A freelance translator works with Claude for some jobs and with other AI assistants for others. Each one knows only what she has told it, and she wants a single set of notes about herself that belongs to her and follows her from one assistant to the next.

Configure Memory, a plugin listed in the Claude marketplace on claude.com, is aimed at that wish. Its listing sums it up as "Portable memory you own, across your AI assistants" and describes Configure as one memory that goes with the user between AI assistants. The notes live in a Configure profile, which Claude can read, search and add to when she asks. She starts from the "Add to Claude" button on the plugin's marketplace page, and she manages the profile itself at configure.dev.